**Turning off extensions or local MCP servers in Claude Desktop**

Extensions, the extension directory and local MCP servers are all enabled in Claude Desktop unless an administrator changes that. Each has its own Boolean policy for Team and Enterprise plans, with true as the default. Local MCP servers are governed by `isLocalDevMcpEnabled`, access to the extension directory by `isDesktopExtensionDirectoryEnabled`, and extensions themselves by `isDesktopExtensionEnabled`. Enterprise plan owners can also manage these three controls from Organization settings, which is in beta.